Installing anything on staff laptops takes months at a construction firm, yet the risk manager needs a list of AI agents in use and a way to tell whether a person or a program triggered an action. KnowBe4 Agent Risk Manager suits this, with no on-device software to deploy. It uses the Claude Compliance API to inventory AI agents and Claude usage, map activity back to its human, system, or agent source, and detect risks such as prompt injection, sensitive information disclosure, excessive agency, and unbounded consumption. She should plan around its timing: general availability is planned for November 2026.

For a Claude Enterprise organization, the Primary Owner must enable the Compliance API from Organization settings > API, as no other role can. An access key is then created, and the KnowBe4 setup guide covers the connection.